Claude Sonnet 5 (`claude-sonnet-5`) made what Anthropic called "substantial gains" over Claude Sonnet 4.6. Anthropic's changelog named four areas of improvement: reasoning, tool use, coding, and knowledge work. The baseline for all four is Claude Sonnet 4.6, and the assessment is Anthropic's own, made when it announced the model as its most agentic Sonnet yet.